Aisha, on call for a media company's platform team, is tracing why a colleague's coding session never got a reply. In the log she finds a line about a connection that got no response in 30 seconds.

The log belongs to a runner in a Claude Code self-hosted environment, the public beta on Team and Enterprise plans that serves cloud sessions from inside a company's network. On runners at v2.1.287 or later with the default `--log-level info`, either of these texts points to the same checks:

```text
SSE connect failed (no response in 30s)
SSE liveness timeout
```

They concern the event stream, the long-lived response from `api.anthropic.com` that delivers a session's messages. Aisha should check that the proxy forwards the event stream request, that it passes the response's headers and data through as they arrive, and that it doesn't drop the connection.